**Preserving what a channel already stores, in four moves**

To manage a configured Claude Tag channel from Terraform without losing its settings or typing a resource block (beta Claude Tag API, Claude Enterprise organizations only):

1. Declare the import with the channel's `slch_` ID:

   ```hcl
   import {
     to = anthropic_beta_claude_tag_slack_channel.incidents
     id = "slch_011CZkZmRt4vNq8sHbYw2KdX"
   }
   ```

2. Have Terraform write the resource block and stored settings to a file with `terraform plan -generate-config-out=channel.tf`.
3. Read through the settings in `channel.tf`.
4. Finish with `terraform apply`, after which the `import` block is removable.

A Slack workspace is imported the same way.